Mei runs platform engineering at a travel company whose services are written in several languages. She needs one checklist showing which release of each Anthropic library lines up with the newest version of the API.

Anthropic's changelog names eight new major versions that send API version 2026-10-21 by default: seven client SDKs (language libraries for the API) and the ant CLI (the command-line tool).

- Python SDK 2.0.0
- TypeScript SDK 1.0.0
- C# SDK 13.0.0
- Go SDK 2.0.0
- Java SDK 3.0.0
- PHP SDK 1.0.0
- Ruby SDK 2.0.0
- ant CLI 2.0.0

The numbers are not the same across languages, so a blanket instruction such as "move everything to 2.0.0" would be wrong. It fits Python, Go, Ruby and the ant CLI, while TypeScript and PHP are at 1.0.0, Java is at 3.0.0 and C# is at 13.0.0.